Per-message effort is the form of the Claude API's effort setting that changes the level between user turns of a conversation. Effort governs how many tokens the model spends, and the per-message form varies it while keeping the cached prefix, the earlier part of the prompt held in the prompt cache. It suits conversations in which some turns are routine and others hard, because the level can be raised only where a turn needs it.